**Seeing and removing what a session has attached**

Someone on a tax-preparation app uploaded last year's form by mistake, and support wants to take it off the session. The developer's own table of attachments has drifted from reality, so he cannot tell what the session actually holds.

Claude Managed Agents (beta) tracks these attachments as session resources and offers endpoints for managing them:

```http
GET    /v1/sessions/{session_id}/resources
GET    /v1/sessions/{session_id}/resources/{resource_id}
POST   /v1/sessions/{session_id}/resources/{resource_id}
DELETE /v1/sessions/{session_id}/resources/{resource_id}
```

The first lists everything attached. On a single resource, `GET` retrieves it, `POST` updates it, and `DELETE` removes it from the session. He lists the resources, confirms the wrong form with a `GET`, and sends the `DELETE`. Every request carries `anthropic-beta: managed-agents-2026-04-01`, `anthropic-version` and an API key. The Python and TypeScript equivalents are `list`, `retrieve`, `update` and `delete` under `client.beta.sessions.resources`.